The Eon plugin in the Claude marketplace includes five skills: aws-onboarding, backup-policy-creation, cost-explorer-query, gcp-onboarding, and ransomware-remediation. Two of them, aws-onboarding and gcp-onboarding, bring cloud accounts onto the Eon platform. Of the other three, backup-policy-creation handles new backup policies, cost-explorer-query answers questions about cloud-resource consumption, and ransomware-remediation investigates findings on Eon-protected resources and builds a playbook for restoring them.